**I edited my MCP tunnel config and nothing changed. Also, we deploy with Argo CD, so which instructions apply to us?**

Editing a setting on a running install of the MCP tunnel stack in Claude Enterprise is only half the job. After the edit, you have to apply the change before the running stack uses the new value.

For Argo CD, use the Helm configuration instructions. The same goes for installs deployed with `kubectl apply`. The exception is any instruction that names your tool specifically: when a step is written for Argo CD or for `kubectl apply`, follow that one in place of the general Helm version.